To set up an SAP HANA connection interactively for use from Claude Code, a user runs:

```
npx hana-cli connect
```

That command is one of two routes. The other is to supply credentials in a place that gets checked, such as `default-env.json`, `.env` or another standard source. Configuring credentials by either route is the step that follows installation of the SAP HANA CLI plugin from the Claude marketplace.